# An onboarding conversation about an EFS workspace

A new engineer asked a colleague about the team's Claude Platform workspace, which was configured for Enterprise Frontier Safeguards (EFS), a beta Zero Data Retention (ZDR) offering that writes encrypted safety data to the customer's own bucket.

**Engineer:** We call Claude Opus 5.6 through the Messages API. I thought that model needed retention.

**Colleague:** Claude Opus 5.6 requires 30-day data retention unless the organization qualifies for ZDR on it. An organization eligible for EFS can use EFS for that model. One with a Legacy ZDR arrangement might not need EFS, if it can use the model under Legacy ZDR.

**Engineer:** Does coverage end when I switch models?

**Colleague:** No. EFS covers Messages API requests in this workspace regardless of model.

**Engineer:** What about a file I upload, or a request that uses code execution?

**Colleague:** Data that platform features store for their own use isn't covered, even within a Messages API request. That includes Files API uploads, code execution containers, Batch API results, and Claude Managed Agents sessions.

**Engineer:** Would Claude Opus 5.6 work the same way on another cloud?

**Colleague:** On Amazon Bedrock and on Claude Models on Google Cloud (Google managed), EFS might not write that model's data to the bucket, and eligible customers can qualify for ZDR on it without one. On Google Cloud, ask the Anthropic account team to confirm ZDR for it before relying on it, even with a bucket in place.

**Engineer:** Is any data off limits?

**Colleague:** Protected health information. EFS isn't HIPAA-eligible and isn't covered by a Business Associate Agreement.